`EnvironmentWorker.run()` represents the in-process way of serving a self-hosted Claude Managed Agents environment: a single process both polls for work and executes the tools. The alternative gives each session its own container. There, a thin orchestrator wraps the SDK's mid-level poller and starts a fresh container for each `work` item the poller yields. The container's entrypoint runs either the CLI command `ant beta:worker run` or the SDK call `EnvironmentWorker(...).handle_item()`, which services one already-claimed item. Sessions that attach memory stores must use `handle_item()`.